**When a signed-in user's token is missing a scope**

A person who has already signed in to a Claude connector may ask for something their token doesn't cover, such as a tool that needs the `orders:write` scope. The MCP server can recover the call by answering from its HTTP-level gate like this:

```http
HTTP/1.1 403 Forbidden
WWW-Authenticate: Bearer error="insufficient_scope", scope="orders:write"
```

On seeing the `insufficient_scope` error, Claude asks the person to authorize again and, once they agree, repeats the tool call using the fresh token. A `403` without that challenge ends as a terminal error. The MCP specification calls this sequence the Step-Up Authorization Flow.